A business owner approving outreach to a list should have a real choice rather than an all-or-nothing one, and cannot be expected to know about the risk to the sending domain's reputation. For those two reasons, verified contacts and inferred (unverified) contacts are always to be kept apart when Claude asks for approval, for instance by offering to approve everyone, approve only the verified contacts, or make changes. The rule and its reasoning come from the outreach-composer skill, part of Anthropic's Small Business plugin.